The address mcp.kitscout.dev is where a connector named Kitscout connects. That connector comes packaged with three skills, whose names are before-you-build, check-my-stack and find-agent-tools. Together, the one connector and the three skills make up what the Claude Marketplace listing shows as included in the plugin called KitScout.